**A prior memo and an uncertainty request in a Claude Cowork outside counsel review**

A prior partner-review memo and the instruction "flag anything you're not confident about" each improve an outside counsel review draft in Claude Cowork. The memo goes into the working folder, and Claude matches its structure and tone. The instruction is added to the prompt, and it shows the user which billing entries to verify against the invoice before raising them with the law firm.